`value`, inside the `headers` list of a `bearer` Claude Tag Bundle credential, holds a header's complete contents, including any scheme. For an `Authorization` header that uses the Bearer scheme, this means `Bearer <secret>` and not the bare secret. A Python `auth` object for the Claude Tag API (beta, Claude Enterprise organizations only) builds the string explicitly, with `secret` holding the service's API key:

```python
auth={
    "type": "bearer",
    "headers": [{"name": "Authorization", "value": f"Bearer {secret}"}],
}
```